**Using AWS credentials to retrieve a file's content**

With an AWS access key ID, secret access key, session token, region and workspace ID in environment variables, curl can sign the request itself using AWS SigV4:

```bash
curl https://aws-external-anthropic.$AWS_REGION.api.aws/v1/files/$FILE_ID/content \
    -H 'anthropic-version: 2026-10-21' \
    --aws-sigv4 "aws:amz:$AWS_REGION:aws-external-anthropic" \
    --user "$AWS_ACCESS_KEY_ID:$AWS_SECRET_ACCESS_KEY" \
    -H "x-amz-security-token: $AWS_SESSION_TOKEN" \
    -H "anthropic-workspace-id: $ANTHROPIC_AWS_WORKSPACE_ID"
```

The region appears twice, in the hostname and in the signing string, while the workspace travels as a header. This is the Download File call on Claude Platform on AWS, which works for files that a tool generated.